**Q: How did Zendesk evaluate models before picking one for its custom agents?**

The team of Abhinay Kathuria, Director of AI/ML at Zendesk, tested models from Anthropic and other providers on the testing system used across Zendesk products. According to Anthropic's Zendesk case study, that system scores each model on 15 metrics, using agents like the ones customers actually write. The team runs it again whenever a new model comes out. Getting the answer right matters a lot here because custom agents, the AI agents that Zendesk customers create for their own service work, act on real customer requests. Zendesk chose Claude Sonnet 4.6.